Every night an online furniture shop submits thousands of product descriptions to Claude as one bulk job. One service submits the job, a second collects the output, and an operator sometimes has to halt or remove a job. The team wants each of them to hold only the permissions it uses.

Claude Platform on AWS splits batch processing into five IAM actions under the `aws-external-anthropic` prefix:

- `CreateBatchInference`: `POST /v1/messages/batches`
- `GetBatchInference`: `GET /v1/messages/batches/{id}` and `GET /v1/messages/batches/{id}/results`
- `ListBatchInferences`: `GET /v1/messages/batches`
- `CancelBatchInference`: `POST /v1/messages/batches/{id}/cancel`
- `DeleteBatchInference`: `DELETE /v1/messages/batches/{id}`

The submitting service gets `CreateBatchInference`. The collector gets `GetBatchInference`, which covers both looking at a batch and fetching its results. The operator gets `ListBatchInferences` to find jobs, along with `CancelBatchInference` and `DeleteBatchInference`. The list action is the only plural name of the five.